A law student enrolled in a structured commercial prep course already has that course's calendar, so a second study plan needs a defined role beside it. A student whose profile lists `self` or `N/A` as the prep course has nothing to supplement. In Anthropic's claude-for-legal repository, the Law Student plugin's `/law-student:study-plan` skill tells these cases apart through the `Prep course` field of `~/.claude/plugins/config/claude-for-legal/law-student/CLAUDE.md`. Only a named commercial course triggers Step 2.5, "Supplement vs. replace".